# Permissions and safeguards in Claude Code 2.1.281

Claude Code runs commands on the user's behalf, so it has mechanisms that govern what may run: permission prompts, auto mode with its permission classifier, a check for dangerous `rm` commands, and a sandbox. Version 2.1.281 refined several of them.

Auto mode can handle permission prompts that would otherwise go to the user. For people weighing it, the `/insights` command gained an auto mode recommendation. It looks at the user's recent sessions and estimates how many permission prompts auto mode could have handled.

Two improvements apply once auto mode is in use. The first concerns the permission classifier after a session is resumed in a new process: it can now reuse its earlier prompt cache instead of rewriting it. The second concerns denials. The denial message was reworked so that Claude treats a denial as covering the outcome, not only the exact command that was denied.

The dangerous-rm check was widened to flag three more kinds of removal target:

1. a shell variable followed by a top-level directory name;
2. a variable derived from the working directory;
3. a target made only of a backslash.

Finally, sandbox guidance on macOS became more specific. When a local development server can't bind a port, Claude now points the user to the `sandbox.network.allowLocalBinding` setting.